The label showing which server answered has gone blank in a developer's debugging panel. Her client was written from the originally accepted stateless design and looks for the server's identity at the top of the discovery reply.

The Model Context Protocol (MCP) moved that value. After SEP-2575 ("Make MCP Stateless", created 2025-06-18) became Final, PR #3002 removed the top-level `DiscoverResult.serverInfo` field to avoid duplicate representations and introduced this key in a result's `_meta` (metadata):

```
io.modelcontextprotocol/serverInfo
```

Her panel should read the identity from result `_meta` instead. Servers SHOULD include this metadata on every result, not just on discovery, unless specifically configured not to do so. Because it is optional, the client must be ready for results that lack it. The current MCP specification is the authority on the details.